In Anthropic's Marketing plugin (anthropics/knowledge-work-plugins), the `/seo-audit` skill assesses each keyword opportunity on several points. Primary keywords are high-intent terms tied directly to the product or service, and secondary keywords are supporting terms and variations. Search volume signals are rated high, medium or low, while keyword difficulty is rated easy, moderate or hard. Long-tail opportunities are specific, lower-competition phrases with clear intent. Question-based keywords are "how to", "what is" and "why does" queries that mirror People Also Ask results.